**Q: My platform team has a working key for the Claude Code Analytics API. Can security borrow it for the Compliance API instead of setting up something new?**

Plan on a separate setup. Anthropic's analytics APIs (the Claude Enterprise Analytics API and the Claude Code Analytics API) and the Compliance API are two API families that use different keys and are provisioned separately. Having analytics access does not mean the Compliance API has been set up.

They also answer different questions. The analytics APIs report aggregated usage and cost figures, while the Compliance API returns per-event records. To get your security team started, enable the Compliance API for the organization, then create a Compliance Access Key with scoped permissions or an Admin API key.